**Q: Where does my API key go in cli_project? I was about to paste it into main.py.**

It goes in the project's `.env` file rather than in `main.py`. For the MCP (Model Context Protocol) chatbot project `cli_project.zip` from the Claude Academy course "Claude with Google Cloud's Vertex AI", configuration starts with adding your Anthropic API key to `.env`, which should contain this line:

```bash
ANTHROPIC_API_KEY="your-api-key-here"
```

Replace `your-api-key-here` with your actual key and keep the variable name `ANTHROPIC_API_KEY` exactly as written. This is Step 1 in the project's `README.md`. Step 2 is installing the dependencies, using either UV (recommended) or pip.